An endpoint with no typed method in the Anthropic TypeScript SDK can still be called through the client you already configured, and the client's options, such as retries, apply to that call. Say the path is `/some/path` and it needs both a body field and a query argument:

```typescript
const client = new Anthropic();

await client.post("/some/path", {
  body: { some_prop: "foo" },
  query: { some_query_arg: "bar" }
});
```

Methods named after HTTP verbs, including `client.post` and `client.get`, are what handle undocumented endpoints.